**Porting `continue_unthreaded` from Python to other SDKs**

*Our Python service creates the SDK thread helper with `unsupported_request_behavior` set to `continue_unthreaded`. What are those called in Go, Java and the rest?*

This option of the helper for Claude message threads (beta, header `message-threads-2026-08-12`) sends a conversation without `thread` when a continue request still returns a 404 right after a replay. Without it, the helper replays on every turn. The spellings by language:

| SDK | Option | Value |
| --- | --- | --- |
| Python | `unsupported_request_behavior` | `continue_unthreaded` |
| Ruby | `unsupported_request_behavior` | `:continue_unthreaded` |
| TypeScript | `unsupportedRequestBehavior` | `continue_unthreaded` |
| PHP | `unsupportedRequestBehavior` | `continue_unthreaded` |
| Java | `unsupportedRequestBehavior` | `CONTINUE_UNTHREADED` |
| C# | `UnsupportedRequestBehavior` | `ContinueUnthreaded` |
| Go | `UnsupportedRequestBehavior` | `BetaMessageThreadUnsupportedRequestBehaviorContinueUnthreaded` |

Set it when you create the helper.